# Design note: per-session behavior set on a deployment

A deployment in the Claude API's beta Managed Agents names an agent, an environment and initial events for the sessions created from it. It is created through `POST /v1/deployments`, which optionally takes the `anthropic-version`, `anthropic-beta` and `anthropic-workspace-id` headers. Two optional body parameters, `async_tools` and `budget`, are set once on the deployment and then govern each session it creates.

## Waiting on tools

By default `async_tools` is `{"type": "disabled"}`, and the agent pauses until its tool calls return results. With `{"type": "enabled"}`, it can carry on with other work and respond to messages in the meantime. Enabling it has a precondition: if any model available to the agent lacks async tool support, the request gets a 400.

## Limiting spend

No cap applies to sessions unless `budget` is present. When it is, the limit is enforced and is stamped onto every session at the moment that session is created. `max_list_cost` gives the most list cost a single session may accrue, with `amount` as a string in cents.

The measure is list price, whatever discount has been negotiated, so the limit is reached no later than the actual charge reaches the same figure. A deployment whose agent uses a model without a public list price is rejected. Multiagent rosters are checked in full again on each fire of the deployment, when the cap is copied, and fail closed in the same way.

This JSON fragment of a request body enables async tools and caps each session at $25.00:

```json
{
  "async_tools": {"type": "enabled"},
  "budget": {
    "type": "limit",
    "max_list_cost": {"amount": "2500", "currency": "USD"}
  }
}
```